# Code review: porting a Python Messages API client from Claude Opus 5 to Claude Fable 5.2

The change under review swapped the model ID and left the rest alone. Here `content` is the list of content blocks in the response.

```python
model = "claude-fable-5-2"
thinking = {"type": "disabled"}
answer = content[0].text
```

**What can stay.** The request structure needs no rewrite, since Claude Fable 5.2 follows the Messages API and tool use patterns of Claude Opus 5. The 1M token context window, the 128k maximum output tokens, the 512-token prompt caching minimum and mid-conversation system messages are unchanged, as are the restrictions on prefill and sampling parameters.

**Line 2: remove.** Disabling thinking worked on Claude Opus 5 at effort `high` or below. Adaptive thinking can't be switched off on Claude Fable 5.2, so this line causes a 400 error whatever the effort level. If the goal was fewer tokens, choose a lower effort level.

**Line 3: select by type.** Claude Fable 5.2 puts `thinking` blocks first, so position 0 isn't a safe place to look for the answer.

```python
answer = "".join(block.text for block in content if block.type == "text")
```

**Missing: a new look at `max_tokens`.** The limit covers thinking and response text together. A value chosen while thinking was disabled should be revisited.

**Missing: narration between tool calls.** Claude Opus 5 returns it in `text` blocks. Claude Fable 5.2 returns it in progress-update `thinking` blocks, no more than one ahead of each tool call, so the filter above skips it. To display it, set `thinking.display` to `"updates"` (beta, reasoning stays hidden) or `"summarized"` (updates and reasoning), then render the non-empty `thinking` blocks between `tool_use` blocks.